# Decision guide: spend limits or usage and cost reports in the Anthropic TypeScript SDK

Administrators who track spending through the Anthropic TypeScript SDK work with two resources: spend limits, and usage and cost reports. The question being asked decides which one fits and which version is required.

**What is my Console organization's usage-tier cap?** Look at spend limits. Version 0.135.0 (2026-10-15) began returning a Console organization's usage-tier spend cap as a spend limit. It is read-only. The same release added `speed` and `usage.speed` to Messages.

**Which limits belong to one workspace?** Use list spend limits with the `workspace_id` filter from 1.0.0 (2026-10-21), the release that also added the `usage_tier` scope type. Plan this upgrade with care, because 1.0.0 added support for API version 2026-10-21 as a breaking change.

**What if listing spend limits returns an error?** Check for `organization_type_not_supported`, which 0.134.0 (2026-10-14) added to spend limit lists.

**How does usage or cost break down?** Choose the usage and cost reports by dimension, introduced in 1.2.0 (2026-10-23). That release marked the older reports as legacy, so new code should prefer the newer ones. It also added support for message threads.

**How do I view figures per parent organization?** Filtering and grouping by parent organization reached the usage and cost reports in 1.7.0 (2026-11-09).

**Do I need telemetry instead of cost figures?** Telemetry destinations are a separate Admin API resource. Version 0.134.0 added them, together with a test endpoint for a destination, in the release that also gave Managed Agents agents `execution_identity`.